Per-message effort adjusts how many tokens Claude spends from one point in a conversation onward, and it does so without losing the prompt cache. The mechanism is a per-message `output_config`. Claude Fable 5.2, Claude Mythos 5.2 and Claude Opus 5.6 support it, but only on supported platforms, so availability depends on where the model is accessed as well as on the model.